**What does the response look like when I list an organization's roles?**

*New to the Claude Compliance API here. Do I get back a bare JSON array I can loop over directly?*

You get an object that wraps the array. A response from List Compliance Roles (`GET /v1/compliance/organizations/{org_uuid}/roles`) has three top-level fields: `data` is an array of role objects, `has_more` is a boolean, and `next_page` is either a string or null. Loop over `data` for the roles themselves, and use the other two fields for pagination. A sample 200 response:

```json
{
  "data": [
    {
      "id": "rbac_role_01SGBg3kEnZrdsVR2QmyJbvD",
      "created_at": "2025-03-12T18:22:41.123456Z",
      "description": "Full administrative access to organization settings and members",
      "name": "Organization Admin",
      "updated_at": "2025-03-14T09:05:17.456789Z"
    }
  ],
  "has_more": true,
  "next_page": "cGFnZV90b2tlbl9leGFtcGxlXzE3MzQ1Njc4OTA="
}
```